When many separate conversations share one long system prompt, an agent on the Claude API can keep paying to write that prompt into the cache at the start of every conversation. This happened in the Claude Cookbook's claims-adjudication example from August 9, 2026: with only automatic caching enabled, the first turn of every claim rewrote the system-prompt manual, because auto caching spreads the prefix cost across one conversation and no further. To have each subsequent conversation read the manual from the cache, the guide set an explicit cache breakpoint, a `cache_control` field of `{"type": "ephemeral"}`, on the system block.